**Annotated session history: ten idle runs block an eleventh**

This history follows a Claude Managed Agents session using dynamic workflows (beta). A workflow run is a background execution of a program the agent wrote to coordinate other agents.

1. **Ten runs are open, and the user sends `user.interrupt`.** The agent's turn stops. No event from a client ends a run, so all ten stay open. In this session the interrupt pauses four of them.
2. **The other six reach the session's budget.** They pause. A tool call is waiting, so the session reports `idle` with `requires_action`. With nothing waiting, it would have reported `budget_reached`.
3. **The client answers the call and raises the budget.** The six resume. The four that the interrupt paused do not. Had the session's usage included a model with no list price, raising would not have worked, and only removing the budget would have resumed runs.
4. **The agent tries to start run eleven.** Its tool call gets an error, and a `workflow_run.error` arrives with `error.type` `max_workflow_runs_error`. The default is 10 open runs, idle ones included.

A slot opens when a run ends, and a session can start any number of runs over its life. The client can ask the agent to continue or stop the four paused runs. Left alone, they keep using up their lifetime (24 hours by default, or an agent-set value that no event reports) and can end with `timeout_error`. Archiving the session can end open runs too.